**How many round trips does one slow job cost?**

Before rewriting the build assistant for his mobile game, Yusuf sketches the traffic. His custom `run_tests` tool needs 4 minutes, and he fears a stream of polling requests.

With async tools on the Claude API, a typical exchange on `claude-opus-5-6` takes three requests, with the wait tool (`{"type": "wait_20261101", "name": "wait"}`) in `tools` from the first:

1. The application sends the user's task, and Claude calls `run_tests`.
2. Immediately, it sends a result for `run_tests` with `status: "running"`. Claude says that the tests are running and calls `wait`.
3. Once the tests finish, it sends a result for `wait` together with a second result for `run_tests` that holds the outcome. Claude reports which test failed.

During the gap between requests 2 and 3, the application simply leaves the `wait` call unanswered. Claude can also end its turn while a call is running, so Yusuf's loop continues until no call is running.